A logistics firm opened a new branch office, and Samir, the administrator, was told its address range had been added to the organization's IP allowlist. He wants to confirm which range went in and whether it was switched on at the time.

The Compliance API shows both. `GET /v1/compliance/activities` records the addition as `org_ip_restriction_created`, with two optional fields. `ip_range` is the range added to the allowlist, such as "192.0.2.0/24". `ip_range_active` is true if the range was active when added and false if it was saved but inactive.

Being listed does not guarantee enforcement. The range is not enforced while it is inactive or while the IP allowlist is turned off. Samir should also expect gaps in older history, because each field is absent for activities recorded before it was added.